**cold-start-interview on output that feels off**

In Anthropic's claude-for-legal repository, the product-legal plugin's cold-start-interview skill ends setup with a note for the user about the practice profile, the file that stores the team's legal positions and risk calibration. One line covers unsatisfying results: "When a skill's output feels off, that's usually a position to tune. The output will tell you which one." The note says "usually," so it presents a position needing adjustment as the common cause, not the only one.